An office manager named Idris is arranging a two-day team meeting in Bordeaux. He needs rooms for colleagues travelling in, a place for dinner and a shop for last-minute supplies. He has no business names in mind, only a sense of what each need looks like.

The pagesjaunes plugin for Claude is built around that starting point. According to its listing in the Claude marketplace, a user describes what they need and discovers a selection of the most relevant French businesses to help them. The listing names five kinds: tradespeople, restaurants, hotels, shops and services near the user.

For Idris, the method is to state each need in the Claude conversation, such as a hotel for his colleagues or a restaurant for a group dinner. Hotels, restaurants and shops all fall within the categories that the pagesjaunes listing says it covers.